# Troubleshooting custom tool runs in the TypeScript Claude Agent SDK

These entries concern a script that loops over `prompts` and calls `query()` with `options` that register an in-process MCP server containing a custom tool.

**It is unclear whether Claude called the tool at all.** The final answer alone does not show this. Assistant messages (`AssistantMessage` objects) carry the tool calls Claude made during a turn, so printing them ahead of the result separates tool use from answers given out of Claude's own knowledge. Test for `message.type === "assistant"`, loop over `message.message.content`, and log blocks whose type is `"tool_use"`:

```typescript
for (const prompt of prompts) {
  try {
    for await (const message of query({ prompt, options })) {
      if (message.type === "assistant") {
        for (const block of message.message.content) {
          if (block.type === "tool_use") {
            console.log(`[tool call] ${block.name}`, block.input);
          }
        }
      } else if (message.type === "result" && message.subtype === "success") {
        console.log(`Q: ${prompt}\nA: ${message.result}\n`);
      }
    }
  } catch (error) {
    console.error(`Call failed: ${error}`);
  }
}
```

**The log shows a `ToolSearch` call that nobody defined.** This is expected. Tool search, which loads tools on demand, is on by default in the Agent SDK. The extra entry is Claude loading the deferred schema of the custom tool. It may appear in the output, and nothing in the tool's code needs to change.

**One failing prompt stops the whole batch.** A single-shot `query()` throws after yielding an error result, and the Python version raises in the same situation. Wrap each prompt's `for await` loop in its own `try`/`catch`, as above (`try`/`except` in Python). The handler logs the failure and the outer loop continues with the remaining prompts.